A new hire, Sam, spots several things worth changing in the team's Claude on-call setup and asks who is allowed to change what.

Anthropic's On-Call Kit (anthropics/oncall-kit) sorts everything into four kinds of content. Skills describe how to investigate, report and hand off; they live in `skills/`, and humans change them by pull request, with Claude proposing. Policy covers thresholds, routing and severity in `ONCALL.md` at the repo root; only humans change it, by pull request.

Routines are scheduled instructions telling Claude when and where to run standing work. They live in the Slack channel, and anyone there, Sam included, changes them by saying so in the channel. Memory means `lessons.md` and `paging-log.md` at the repo root, which Claude appends to directly and humans prune, plus channel memory kept on Anthropic's side. Files always outrank channel memory.